**Decision guide: when canva-creator has Claude involve the owner**

The canva-creator skill in Anthropic's Small Business plugin sets out checks that Claude runs by itself and points where the business owner's input decides the next move. This guide covers three situations from the skill's gotchas file.

**Is the owner a Canva Pro or Teams user who needs a brand template?**
If so, Claude does not select one automatically. It shows the candidate templates that it found in the owner's Canva library and asks which to use. In the skill's example, each of three candidates carries its last-edited date, such as "Summer Promo - Green" last edited April 2026, and the message ends with "Which one should I use?"

**Is Claude drafting a run of captions?**
Two habits guard against voice drift, the slide from the brief's tone into generic copy. Before starting, Claude fixes on 2–3 voice markers taken from the brief. Before each new caption, it reads the first draft caption again.

- If the owner raises no objection, Claude keeps to those habits.
- If the owner says that a caption does not match the voice, Claude re-reads that caption and flags it as the recalibration point for the remaining drafts.

**Is Claude about to stage posts in HubSpot?**
Ahead of the call to `POST /social/posts`, Claude checks each post's `scheduledAt` value, its scheduled time, against the current time in UTC.

- A post whose date is still in the future passes the check.
- A post whose date has passed is surfaced to the owner, and Claude asks whether to skip it or reschedule it. The skill's sample question offers rescheduling to next week.